**I'm writing a small client for the organization RBAC part of the Claude API and naming my types after the reference. I had assumed a role's permission is just called `Permission` there. Is that right?**

No, the name is longer. In the Claude API's reference for organization RBAC (role-based access control) roles, an RBAC Role Permission is represented by the `RBACRolePermission` object. If you want your type names to match the reference, use that exact spelling, with `RBAC` in capitals and no underscores.

The object is documented together with the List RBAC Role Permissions endpoint, `GET /v1/organizations/rbac_roles/{rbac_role_id}/permissions`, which lists the permissions that an RBAC Role grants.